**Briefing: where smb-onboard's website findings go**

Anthropic's Small Business plugin is a set of skills, and what its onboarding skill, smb-onboard, has Claude extract from an owner's website is passed to other parts of the plugin. The skill's website-research reference names a destination for each field.

**Offer, audience and area.** What the business actually sells becomes business context, sharper than a one-line description from the owner alone. The audience (consumer, business, both, or a specific niche) goes to every skill that drafts customer-facing copy. Local-service and retail skills receive the service area or locations.

**Price positioning.** Proposal and marketing skills draw on whether the business is premium, budget or mid-market. Claude is told to infer this positioning and not to guess it as a number.

**Vocabulary.** The words that the business uses for its own work feed `shared/voice-profile.md` directly. The reasoning given is that website text is "real copy in the owner's own hand, even before any email is read."

**Brand values.** These are stored in the `## Business context` block, in its Brand colors and Logo fields, following the format in `onboard-checklist.md`. Claude is told to save the resolved values rather than the raw scrape. With that done, each later skill's artifact reads the same finished tokens and has no need to re-derive them.